**How to inspect the as-tool run of the support-desk example**

These steps cover `examples/support-desk/example-run/as-tool/` in anthropics/single-agent-loop-kit, the second real recorded run of the support-desk example. It compares a fresh baseline with v1, a variant that calls the `diagnostics` subagent as a tool.

1. Finish your own audit of the example first. The run's README warns that its plan gives away the verdicts.
2. Read `plan/PLAN.md` for the verdicts, the eval and its gaps, the break map, the baseline run and the one change, which is under "Item 4". `plan/inventory.tsv` has one row per subagent with the evidence behind its verdict.
3. Look through `results/`. The `probe/` folder holds the two conversations run before the baseline, on which the first token estimate rests. Each variant has its own folder: `baseline/`, `v1/`, `baseline-t01-t10/` and `v1-t01-t10/`.
4. Print the results from `examples/support-desk`:

```bash
python3 ../../skill/scripts/compare.py example-run/as-tool/results baseline v1
python3 ../../skill/scripts/compare.py example-run/as-tool/results baseline-t01-t10 v1-t01-t10
```

The first line compares the two full runs. The second compares four extra reps (repetitions) of tasks t01 and t10.

5. Open `as-tool-diagnostics.diff` to see the code change behind v1. It applies to the example as it is now.

An offline run will not exercise that diff's new path. The example's offline stand-in has router rules that only know `delegate`, the old route to `diagnostics`, so with the diff applied it still sends the device tasks that way. Offline, the new path was covered by the five unit tests in the diff, and it first met a model in the paid run.